**Question: Who actually runs the service if I pick Claude Models on Google Cloud (Anthropic managed)? And who do I authenticate with and pay, Google or Anthropic?**

Anthropic runs it. Claude Models on Google Cloud (Anthropic managed) is the Claude API as operated by Anthropic, and you get to it through a Google Cloud project. The account-side pieces belong to Google: you sign in with Google credentials, Google Cloud IAM decides who has access, and charges go through Google Cloud Marketplace billing. So the split is that Anthropic operates the API while Google Cloud supplies identity, permissions and the bill. Keep it separate in your head from Vertex AI, which Google operates and which has its own endpoints, request format and feature set.